Harvest-yield charts arrive at a farm-management service a few times a day, hours apart, and each one costs more to process than the developer expected from Anthropic's per-chart figures. The spacing of sessions explains part of it.

On Claude Managed Agents, a session's first request reads the agent's shared system prompt and tools from the prompt cache when another session of the same agent ran in the previous 5 minutes. Anthropic's costs for Chartography, a chart-reading benchmark, assume that cache read. A chart run on its own cost about $0.03 USD more with Claude Opus 5 or Claude Opus 5.5, and about $0.12 USD more with Claude Fable 5.1. If the charts can wait, the developer can queue them and start sessions of the same agent within 5 minutes of each other. Otherwise, the estimate should include the extra amount for each isolated chart.